Each Claude model ID comes with a deprecation and retirement schedule that is distinct from every other ID's. The format of the ID makes no difference to this rule. `claude-haiku-4-5-20251001`, a dated ID for Claude Haiku 4.5, has its own schedule, and so does `claude-sonnet-4-6`, the dateless ID for Claude Sonnet 4.6. Lacking a date does not exempt an ID from being deprecated or retired on its schedule.